During an overnight eval of a Claude-based report writer, some attempts errored and a few long reports were cut off. The developer's spreadsheet scored all of them as zero, which made the newest prompt look worse than the baseline.

A custom results page for a hillclimb, Claude Platform's loop that scores successive variants of an app, handles these attempts differently. On such a page, built beyond the standard `report.html`, errored and truncated attempts are counted beside the means and never included in them. Means follow the report builder's method: per case over status-ok reps (repeated attempts at a case), then over cases, so the page agrees with `report.html`. The report writer's row would show its mean score with a separate count of errored and truncated attempts alongside, keeping answer quality and failures both visible.